# Reading Event Logs: Four Idles, Four Verdicts

Each log below comes from a Claude Managed Agents session (beta, header `managed-agents-2026-04-01`) in which the agent starts workflow runs, the background executions of programs that coordinate many agents. The test for finished work has two parts. Every run seen in `workflow_run.created` must have its `workflow_run.status_ended`. After that, a `session.status_idle` must arrive with `stop_reason` `end_turn`, and your own request must not have caused it.

**Log A**
```text
workflow_run.created       run 1
workflow_run.status_ended  run 1
session.status_idle        end_turn
```
Done. The only run ended, and an unprompted `end_turn` idle followed.

**Log B**
```text
workflow_run.created       run 1
session.status_idle        budget_reached
```
Not done. The session reached its budget, and a paused run doesn't keep a session `running`. Run 1 has no end event, so it is still open.

**Log C**
```text
workflow_run.created       run 1
workflow_run.status_ended  run 1
user.interrupt             (sent by you)
session.status_idle
```
Not countable. Once you interrupt, an idle counts only if it comes after your next `user.message` or `user.define_outcome`. This one came before either.

**Log D**
```text
workflow_run.created       run 1
session.error
session.status_idle        retries_exhausted
```
Not done. The stop reason says that the agent's turn failed on an error, either because retries were used up or because the error is one that can't be retried, such as a billing failure. Run 1 has not reported an end and might still be running while the session shows this idle.

All four logs contain `session.status_idle`, and only Log A passes both parts of the test.